An application may display Claude's events live and still want each turn as one assembled message, for example to print it afterward. The streaming tool runner (beta) in the Python and TypeScript SDKs covers both needs with a single object per iteration. In Python the assembled result comes from `message_stream.get_final_message()`. TypeScript code writes `await messageStream.finalMessage()`. In either language, the object holding these methods is a `BetaMessageStream`, returned once `stream=True` (Python) or `stream: true` (TypeScript) is set on the runner.